**Agentic coding tools: definition**

Agentic coding tools are AI systems that act as autonomous coding agents. That definition comes from Anthropic's guide on scaling agentic coding across an organization, in Chapter 02, "What is agentic coding?" The guide gives these tools three capabilities: understanding context, planning approaches, and executing entire coding tasks with minimal human oversight. It describes them as "a leap beyond traditional AI code generation."